**Which Managed Agents list returns a bidirectional cursor**

In the Anthropic Python SDK, the beta lists for environment work, deployments, and a session's events, resources and threads all share one page type, `SyncPageCursor`. The list of Managed Agents sessions themselves is typed differently, as `SyncBidirectionalPageCursor[BetaManagedAgentsSession]`, so a type annotation written for the other lists does not describe it. That result comes from GET `/v1/sessions`, and the method behind it is `client.beta.sessions.list`.

```python
# client: Anthropic Python SDK client; params: request parameters
# SyncPageCursor[BetaManagedAgentsSessionThread]
threads = client.beta.sessions.threads.list(session_id, **params)

# SyncBidirectionalPageCursor[BetaManagedAgentsSession]
all_sessions = client.beta.sessions.list(**params)
```